# Worked example: a new member meets organization plugins on a Claude Team plan

Priya joins a company that uses Claude on a Team plan. She opens her plugins list at `claude.ai/customize/plugins/yours` and finds two plugins that she never added.

Team and Enterprise organizations can install plugins for members in two ways. The first plugin, `style-guide`, is **Required**: it's installed and always on, and Priya can neither turn it off nor remove it. The second, `reports`, is **Installed by default**: it appeared in her list with no action from her, and she's free to turn it off.

She opens `reports` to see what's inside. The page lists its skills, commands, connectors, and agents by kind, and one connector isn't on her account yet. She can't add it herself. On Team and Enterprise plans an Owner adds a plugin's connectors for the organization, so she asks an Owner to add it and then connects it with her own account. On a Free, Pro, Max, or Ultra plan, Claude might instead have connected it, or asked her to sign in, when the plugin was added.

An installed plugin is recorded on her account for the organization she's in. Its skills, commands, and connectors are available in chat on web, desktop, and mobile, and those components plus its agents load the next time she starts a Cowork task.

In chat on claude.ai, describing the weekly report would let Claude load the matching skill. Priya picks it herself instead. She types `/`, sees her skills labeled with their plugin names, types `reports` to narrow the menu, and selects the skill. Typing `reports:weekly-report`, in the `plugin-name:skill-name` form, narrows the list too.